**Letter to the engineer inheriting our Claude organization scripts**

Welcome. Two folders are now yours, and each has a history worth knowing.

The first folder holds scripts that call the Admin API. You will find both `client.beta.organization` and `client.organization` in it. On September 30, 2026, methods for ten areas left beta in the SDKs and the `ant` CLI: members, invites, workspaces, organization info, API keys, service accounts, rate limits, workload identity federation, customer-managed encryption keys, and compliance settings. The releases that did this were:

- Python SDK 1.10.0
- TypeScript SDK 0.130.0
- C# SDK 12.52.0
- Go SDK 1.77.0
- Java SDK 2.67.0
- PHP SDK 0.53.0
- Ruby SDK 1.75.0
- `ant` CLI 1.37.0

In those versions the new entry points were `client.organization` and `ant organization`. The same versions kept `client.beta.organization` and `ant beta:organization`, which is why I converted the Python scripts gradually and left a few shell scripts alone. Check the pinned version before you rename a call.

The second folder counts activities per user from the Compliance API Activity Feed. The memory counts need care. Anthropic ran a bulk migration off the legacy memory experience, and its memory activities originally carried a `user_actor` naming the user who owns the memory. From September 28, 2026, they carried a `system_actor` whose `service` is `memory-migration`. Activities recorded earlier were not relabeled, so filtering on that `service` value removes only the newer ones, and older per-user totals may still include migration work.